# Usage tags in Claude Desktop on 3P: an introduction

Usage tags are a beta feature of Claude Desktop on 3P that shows an organization what its work costs. An administrator defines a label, and users supply its value. A firm that bills work to clients, for instance, can define a `client` tag that users fill in on each project and, if the administrator allows it, on a single chat or session. The value then travels with the usage of that work to the organization's collector, the system that receives exported usage. It can also be sent to the model provider in a request header.

Tags are defined in the `usageTags` setting, which holds an array with one object per tag:

```json
{
  "usageTags": [
    {
      "name": "client",
      "required": true,
      "chatsAndSessions": "required",
      "header": "X-Client"
    },
    {
      "name": "team",
      "values": ["Audit", "Tax"],
      "chatsAndSessions": "optional"
    }
  ]
}
```

After the export to the collector is set up, each value arrives as an attribute whose name is `claude.project.` followed by the tag's name. This configuration produces `claude.project.client` and `claude.project.team`. The prefix stays the same whether the tag sits on a project, a chat, or a session. Cost per client is the sum of the `claude_code.cost.usage` metric grouped by `claude.project.client`.

Two version thresholds apply. Tags in general need Claude Desktop 18.57950.1 or later. Version 19.28495.1 or later is needed for tags on chats, sessions, and scheduled tasks, for tags on Code sessions over SSH or in WSL, and for the `header` field. A version older than 19.28495.1 ignores both `chatsAndSessions` and `header`.